A fallback credit token lasts 5 minutes. The token comes with a refusal under the Claude Platform beta `fallback-credit-2026-07-01`, and it lets a retry on another model bill the refused request's cached tokens at the cache read price. Make the retry within that 5-minute window. Once the token has expired, the retry pays the cache write price for those tokens.